Capping an individual's spend, tracing where that cap was inherited from, and handling a member's request to raise it can all be done programmatically, provided the organization is on Claude Enterprise. A Claude Platform (Claude Console) organization has no access to this functionality. One resource covers the limits themselves and a second covers members' increase requests, for a total of eight endpoints. Together they make up Anthropic's Spend Limits API.